# Memo to a new teammate: how our Python service handles MCP connector servers

You'll be maintaining the code that attaches MCP connector servers to running Claude conversations, so here is what it relies on.

Our MCP requests send the beta header `mcp-client-2026-09-15`. You won't find `mcp-client-2025-11-20` beside it, because the newer beta includes the older one and replaces it. It is available on the Claude API and on Claude Models on Google Cloud (Anthropic managed).

When a server's tools join midway, we also send `inline-tools-2026-09-15` and append a `role: "system"` message with a `tool_addition` block. With both headers present, that block's `definition` can be an `mcp_toolset`. How to reach the server is not written there: connection details live in `mcp_servers`.

Watch the response shape. Whenever the API had to fetch tool lists to answer, the content starts with `mcp_tool_listing` blocks, one for each server it fetched. Reading `content[0]` blindly will hand you a listing. We filter for display and store the original, working on parsed JSON:

```python
content = response["content"]
shown = [b for b in content if b["type"] != "mcp_tool_listing"]
messages.append({"role": "assistant", "content": content})
```

Use `shown` for anything that inspects the reply. Only the unfiltered `content` goes into `messages`.

Replaying the assistant message as it came, listings included, has a practical benefit: later requests reuse that tool list, and the server isn't asked for it again. The condition is that `mcp-client-2026-09-15` accompanies every request whose history holds a listing block, including turns that have nothing to do with MCP.